**Capabilities page: turning off web fetch**

The Capabilities page in the Claude Console includes an organization's web fetch settings. These settings govern the `web_fetch` tool in Claude Managed Agents sessions (beta header `managed-agents-2026-04-01`). Once an administrator turns web fetch off there, a `web_fetch` call returns an error result to the agent. The session does not end because of that error and continues running.